A small type foundry wants an agent to rename glyph files, search feature code and run build scripts. The developer added the standard tools in one line and assumed that this covered the shell and the filesystem only.

In Claude Managed Agents, that line grants more. The prebuilt toolset `agent_toolset_20260401` contains eight tools. Six work with the shell and files: `bash`, `read`, `write`, `edit`, `glob` and `grep`. The other two, `web_fetch` and `web_search`, reach the web. A bare `{type: agent_toolset_20260401}` enables all eight, so the foundry's agent has web access unless both web tools are explicitly disabled.

Font builds name no need for finding pages or reading URLs, so the declaration should list both as off:

```yaml
type: agent_toolset_20260401
configs: [{name: web_fetch, enabled: false}, {name: web_search, enabled: false}]
```

The six shell and file tools stay available.